Revenue is split two ways in the spreadsheet behind an initiation report: 20-30 rows by product and another 15-20 rows by geography. Profit and loss is laid out in full across 40-50 line items, reaching back 3-5 years and projecting 5 years forward. The first set of figures describes the Revenue Model tab and the second describes the Income Statement tab, both specified for the Task 2 Excel model in initiating-coverage, a skill in the equity-research plugin of Anthropic's financial-services repository.